Update a Credential is a beta endpoint of the Claude API that modifies a credential already stored in a vault. It is called with the POST method and takes two path parameters, both strings:

```
POST /v1/vaults/{vault_id}/credentials/{credential_id}
```

The `vault_id` parameter is the identifier of the vault that contains the credential. The `credential_id` parameter is the unique identifier of the credential to update. The changes themselves travel in the request body.